HTTP 404 and 403 are the two errors to recognize when writing Claude Office add-in extension attributes through Microsoft Graph. A 404 means the UPN, the identifier of the user being updated, is wrong. A 403 means the `az login` session lacks the `User.ReadWrite.All` permission. The fix for a 403 is for the admin to re-consent or to use an admin account.